Green cells for submitted bios and yellow cells for pending ones marked the Speaker Directory. Automatic formulas counted sessions in the Production Overview. A sheet laid out for the A/V vendor was named Technical Production, and the 11 speakers who still owed bios appeared under Materials Tracking. These sections made up the spreadsheet that Claude produced from Gmail speaker confirmations in Claude Academy's event tracker example.